A contractor writing a nightly export for a publishing house wants every memory store the company has in the Claude API. Her first draft counts upward and sends page numbers 1, 2 and 3, as she has done with other services.

The beta List Memory Stores endpoint (`GET /v1/memory_stores`) pages with a token instead. The first request omits the `page` query parameter. Each response includes `next_page`, a string such as `page_MjAyNS0wNS0xNFQwMDowMDowMFo=`, and she passes that value as `page` in the following request:

```bash
curl -G https://api.anthropic.com/v1/memory_stores \
    --data-urlencode 'page=page_MjAyNS0wNS0xNFQwMDowMDowMFo=' \
    -H 'anthropic-version: 2026-10-21' \
    -H 'anthropic-beta: agent-memory-2026-07-22' \
    -H "Authorization: Bearer $ANTHROPIC_API_KEY"
```

Her loop repeats this with each new token and stops when `next_page` is `null`, which means no more results remain.